**What an MCP server sends first on a new subscription**

Suppose a Model Context Protocol (MCP) 2026-07-28 server establishes a `subscriptions/listen` subscription with the ID `listen-1` and a watched resource changes right away. The server is not allowed to send `notifications/resources/updated` yet, because no notification may go out on a subscription that has not been acknowledged (a MUST NOT rule). The first message bearing `listen-1` in `io.modelcontextprotocol/subscriptionId` has to be the acknowledgment. Over stdio, only messages with that same ID are bound by this order. The acknowledgment's method is `notifications/subscriptions/acknowledged`.